**I'm building our credential rotation schedule. How often should the OAuth client secret for workload authorization grants rotate on self-hosted Claude Managed Agents?**

Leave it off the schedule, because no such secret exists. A self-hosted Claude Managed Agents server authenticates its OAuth client with the agent identity signing key, the key that also signs agent tokens.

The client-related field in an `agent_identity.wag.authorization_servers` entry is `client_id`, the OAuth client ID. It has no default, and you set it if that authorization server needs a registered client. The entry's other fields are `issuer`, `urls`, and `allowed_step_up_scopes`, and none of them holds a secret.